On Monday, the team behind a language-tutoring app finishes connecting its own storage to a Claude workspace. A developer then expects last week's lesson traffic to migrate over, and drafts a release note saying that all past conversations are now covered.

The note needs rewriting. The team set up Enterprise Frontier Safeguards (EFS), the beta offering that gives eligible organizations Zero Data Retention and writes Sealed Safety Data to customer-owned storage, and EFS doesn't reach backward. It applies from the time the configuration takes effect. Traffic from before that point isn't covered, and data written earlier remains where it was written until it expires. An accurate note states that Messages API requests in the workspace are covered from the moment the setup took effect, and that older data stays in its original location.